**Q: `-32023` vs `-32024` in MCP events: what's the difference?**

One is about existence and the other about permission. In the MCP Events extension proposal (SEP-3415, created 2026-10-05), `NotFound` (`-32023`) means that a referenced entity does not exist: either the event name is unknown, or no subscription matches the key on `events/unsubscribe`. The method implies which case applies, and `data.kind`, set to `"event"` or `"subscription"`, MAY disambiguate.

`Forbidden` (`-32024`) means that the authenticated principal is not permitted for this combination of event and arguments, or that its access was revoked. An example of the error object:

```json
{"code":-32024,"message":"Forbidden","data":{"reason":"Access revoked"}}
```

The proposal assigned both numbers provisionally until its acceptance.